**Finding how much fast inference costs per model**

To isolate spend on fast inference mode and see it model by model, filter the Claude API's Get Cost By Dimension report with `speeds[]=fast` and group by `model`. The only other speed value is `standard`, and grouping by `speed` shows the modes as separate rows. Every model is counted unless specific ones are named in `models[]`. This endpoint is in beta, needs the `analytics-usage-cost-2026-08-24` beta header, and is unavailable where HIPAA readiness is enabled for the organization.

```http
GET /v1/organizations/analytics/cost?starting_at=2026-09-01T00:00:00Z&speeds[]=fast&group_by[]=model
anthropic-beta: analytics-usage-cost-2026-08-24
```